**Q: Say ten requests hit my server just as the Zoom access token goes stale. What stops the Zoom plugin's token broker from firing ten refreshes?**

A shared promise works as the refresh lock. In the `TokenBroker` class from the Zoom plugin's "Meeting + Webhooks + OAuth Refresh Orchestration" guide, `getToken()` does this once the cached token is unusable:

```ts
if (!this.state.refreshing) {
  this.state.refreshing = this.refresh();
  this.state.refreshing.finally(() => { this.state.refreshing = undefined; });
}

return this.state.refreshing;
```

The first caller finds no refresh in flight, calls `refresh()` and stores the promise in `refreshing`. Callers that arrive while it is pending skip the `if` block and get that same promise. When the refresh settles, whether it succeeds or fails, the `.finally()` handler clears `refreshing`, so a later call can start a new one.